**Getting copies of Anthropic's compliance documents**

*Question:* Okay, so I've seen that Anthropic has SOC 2 and a couple of ISO credentials for the Anthropic API and Claude for Work. Where do I actually go to read more or ask for the paperwork?

*Answer:* Visit Anthropic's Trust Portal. It is the place to find more information about Anthropic's compliance credentials, and it is also where you request copies of Anthropic's compliance documentation.

For reference while you prepare the request, the credentials that Anthropic maintains for commercial products such as Claude for Work and the Anthropic API are SOC 2 Type I & Type II, ISO 27001:2022 (Information Security Management), ISO/IEC 42001:2023 (AI Management Systems) and a HIPAA-ready configuration (BAA available).